Devon has finished adding workflow instruction packages to an MCP server and now needs connecting clients to know that the server offers them.

The MCP Skills Extension (SEP-2640, created 2026-04-23), which serves Agent Skills over MCP, uses SEP-2133 extension negotiation. Devon declares support in the `extensions` field of the server's capabilities:

```json
{
  "capabilities": {
    "extensions": {
      "io.modelcontextprotocol/skills": {
        "directoryRead": true
      }
    }
  }
}
```

The `directoryRead` setting announces the optional `resources/directory/read` method. If Devon has not built it, an empty object as the extension's value indicates support with no optional features.

The declaration brings obligations. It commits the server to `skills/list`, which enumerates its skills, and to `skills/get`, which returns one skill's entry by URI. A server declaring the extension MUST also declare the `resources` capability, which the snippet above does not show.